**Q: Zoom Windows SDK v6.7.2.26830: how many methods do I have to implement per interface?**

A: The build-errors guide in the Zoom plugin (Anthropic's knowledge-work-plugins repository) gives counts for three interfaces in v6.7.2.26830. `IMeetingServiceEvent` requires 9 methods, made up of 8 plus 1 that is WIN32-specific. `IAuthServiceEvent` requires 6, which is 5 plus 1 WIN32-specific method. `IZoomSDKRendererDelegate` requires 3. "WIN32-specific" refers to methods that the SDK includes conditionally with `#if defined(WIN32)`. These numbers apply to that version only: the same guide notes that SDK versions may have different required methods, so on another release you should check that version's own headers.